A platform team comparing open-source and commercial workload identity software can keep both on the shortlist if Claude API access is a requirement. Anthropic's federation follows SPIFFE, the CNCF standard for issuing identity to workloads, and does not depend on a single vendor. SPIRE, the open-source reference implementation, qualifies, and so do commercial products that conform to SPIFFE. The point to confirm with any candidate is that it emits OIDC-compatible JWT-SVIDs, the signed token form of a SPIFFE identity.